**The text editor tool in the Claude API: a built-in schema with no built-in implementation**

Tool use in the Claude API normally involves two pieces of work. The developer writes a JSON schema, which describes the tool so that Claude knows how to ask for it, and a function implementation, which is the code that carries out the request. For an ordinary custom tool, both pieces come from the developer.

The text editor tool divides this work differently. It is built into Claude, and it lets Claude work with files and directories much as a person would in a standard text editor. Claude already knows the tool's schema, so the developer does not have to describe each operation. Only the schema is built in, however. The implementation that performs the operations still has to be written by the developer.

Five capabilities make up the tool:

- viewing the contents of a file or a directory
- viewing a specific range of lines in a file
- replacing text in a file
- creating a new file
- inserting text at a specific line in a file

Each of these reaches the application as a request. Claude knows how to ask for a file to be created, but the tool does not touch the file system by itself. The application must contain functions that handle what Claude asks for, such as creating files, reading directories and replacing text.

| | Custom tool | Text editor tool |
|---|---|---|
| JSON schema | Written by the developer | Already known to Claude |
| Function implementation | Written by the developer | Written by the developer |

The word "built-in" therefore describes the schema alone, and the file-handling code remains part of the application.